Staff at a consulting firm keep copying whole reports into a chat box before asking Claude about them. The developer who maintains the firm's chat app wants them to type `@document_name` instead and have the file included automatically.

Two MCP (Model Context Protocol) resources can power this; resources are how an MCP server exposes data to clients. The first lists every available document, for example at the URI `docs://documents`. The app reads it when a user types `@` and shows the names as autocomplete choices.

The second fetches one document's contents, for example at `docs://documents/{doc_id}`. When a user submits a message containing a mention, the app reads that resource and injects the document's content into the prompt sent to Claude.